`description` and `version` are two optional fields in a Claude Code plugin's manifest, `.claude-plugin/plugin.json`. The `description` value is the text shown to users for the plugin in `/plugin`. The `version` value holds users on that version until the author changes it. This manifest sets both alongside the required `name`:

```json
{
  "name": "my-plugin",
  "version": "1.0.0",
  "description": "Review, formatting, and database tools for this team"
}
```